Which resource type and attribute path is affected, what class of break it is, and what an existing user sees in Terraform's terms: a reviewer who reports a breaking change in the Anthropic Terraform provider has to name all three. The classes include a configuration that is no longer valid, the same configuration planning differently, and existing state that no longer reads or reads as something else. This requirement comes from the "What to write" instructions of REVIEW.md in anthropics/terraform-provider-anthropic.